An operations analyst at a property-management company, Kwame, is asked how many tokens a long-running thread in the company's Claude Managed Agents session has used in total. The thread went through many turns, and he wonders whether he is looking for a per-turn figure or a running total.

The Claude API's beta object `BetaManagedAgentsSessionThreadUsage` is the one that fits. It holds the cumulative token usage for a session thread across all turns, so it describes the thread as a whole rather than a single turn.

Kwame notes that its scope is one session thread, which matches the question he was asked. He sets aside the similarly named `BetaManagedAgentsSessionThreadStats`, because that object holds timing statistics for a session thread, and he points his report at `BetaManagedAgentsSessionThreadUsage`.